An auction house keeps its lot catalog behind a tool server on the office network, and the developer's first instinct is to hand claude.ai the internal address, `http://lots-mcp.example.corp:8080/mcp`. The server is already routed through a Claude Enterprise MCP (Model Context Protocol) tunnel, so the custom connector in claude.ai takes the tunnel address instead.

Build that URL from three parts:

- the route name, which the tunnel stack maps to the server (`lots`)
- the tunnel domain, copied from the tunnel's page (`abc123.tunnel.anthropic.com`)
- the server's path (`/mcp`)

```
https://lots.abc123.tunnel.anthropic.com/mcp
```

A route named `docs` on the same tunnel would give `https://docs.abc123.tunnel.anthropic.com/mcp`. Connectors are per server: if the auction house later routes a consignor-records server, that server needs one custom connector of its own.